`cms_whats_new` is the CMS Coverage MCP connector's tool for finding recently updated or newly published coverage determinations. By default it covers the last 30 days. It is listed in the Healthcare MCP Tool Reference, the quick guide to MCP connectors that is part of the Prior Authorization Review Skill in Anthropic's anthropics/healthcare GitHub repository.